**`SseException` up to `AnthropicException`: three widths in Java**

`SseException` is the narrowest of three general error classes in the Claude API Java SDK; it catches only error events in a stream. `AnthropicServiceException` adds every error response. `AnthropicException` adds what `AnthropicIoException` covers: connection failures, client timeouts and connections that drop in mid-stream. List them in that order:

```java
try {
    // Claude API streaming call
} catch (SseException e) {
    // error event in the stream
} catch (AnthropicServiceException e) {
    // error response
} catch (AnthropicException e) {
    // anything left, including I/O failures
}
```